A data scientist works in a container built for Python, with no JavaScript runtime in it. He would like Anthropic's command-line coding tool in that container, and he wonders whether he has to set up another runtime himself beforehand.

He does not. The Claude Code CLI Dev Container Feature, from the GitHub repository anthropics/devcontainer-features, automatically depends on Node.js and installs Node.js if it is not already present. His container lacks Node.js, so the condition applies and the feature will install it. His own part is to add the feature to his `devcontainer.json` file:

```json
"features": {
    "ghcr.io/anthropics/devcontainer-features/claude-code:1.0": {}
}
```

Node.js is the one dependency that the repository's README names under its requirements.